The example completion summary in Step 2 of the clinical-trial-protocol skill, part of the anthropics/healthcare GitHub repository, names the six sections of the protocol foundation. In it, SoA stands for Schedule of Activities:

```
Sections Completed (1-6):
  ✓ Section 1: Statement of Compliance
  ✓ Section 2: Protocol Summary (Synopsis, Schema, SoA)
  ✓ Section 3: Introduction (Rationale, Background, Risk/Benefit)
  ✓ Section 4: Objectives and Endpoints
  ✓ Section 5: Study Design
  ✓ Section 6: Study Population (Inclusion/Exclusion Criteria)
```

The list runs from the compliance statement at the start to the study population, with its eligibility criteria, at the end, and Claude uses it as a model for reporting that the step is done.